**Q: How do I control what sits on top of what when overlaying things on the camera in a Zoom App?**

Give each draw call a `zIndex`. The camera mode quick start in the Zoom plugin (Anthropic's knowledge-work-plugins repository) draws the user's own video as the background at `zIndex: 1`, a branded frame above it at `zIndex: 2`, and an optional webview overlay at `zIndex: 3`. In the code, `myUUID` identifies the user, `imageData` holds the frame, and `rtWidth` and `rtHeight` are the dimensions of `renderTarget`, the virtual camera frame.

```javascript
await zoomSdk.drawParticipant({
  participantUUID: myUUID,
  x: 0, y: 0,
  width: rtWidth, height: rtHeight,
  zIndex: 1
});

await zoomSdk.drawImage({ imageData, x: 0, y: 0, zIndex: 2 });

await zoomSdk.drawWebView({
  x: 0, y: 0,
  width: rtWidth, height: rtHeight,
  zIndex: 3
});
```